**The `container` object in a Skills response**

`container` is an object in a Claude Messages API response that used Agent Skills, the folders of instructions, scripts and resources that run through the code execution tool. It describes the container in which the request ran and carries two values: `id`, which identifies the container, and `expires_at`, its expiration timestamp. The `id` is the value you send in a later request to reuse the same container. In the Anthropic Python SDK it is read as `response.container.id`.